**"in_progress" rejected**

*I set `status: "in_progress"` on a `tool_result` to tell Claude the work continues. The Messages API replied `Input should be 'running', 'completed' or 'failed'`. Is there a longer list somewhere?*

There isn't. With async tools, a `tool_result` block's `status` takes exactly one of three strings, `"running"`, `"completed"` or `"failed"`, and any other value returns that 400 `invalid_request_error` before Claude is called. For work that is still going, use `"running"`:

```json
{"type": "tool_result", "tool_use_id": "toolu_01", "status": "running", "content": "Indexing continues."}
```

Deleting the field isn't a substitute, because a result with no `status` is final. Also keep `is_error` off any block that sets `status`, since the two fields can't be sent together.